`arn:aws:iam::123456789012:role/*` is an example of a broadened `subject_prefix`, the field that a Claude Workload Identity Federation (WIF) rule matches against the calling AWS role's ARN. Such a value fits one case only: multiple IAM roles that are meant to map to the same Anthropic service account. In any other case the rule should name the exact role ARN and stay as specific as the workload allows.